**How to prepare a Zoom SDK support request with the Zoom plugin's checklist**

The Zoom plugin is a partner-built Claude plugin for planning, building and debugging Zoom integrations, kept in the anthropics/knowledge-work-plugins repository on GitHub. Its reference on SDK logs and troubleshooting lists what a developer should include when contacting Zoom support about an SDK problem.

1. **State the SDK version.** This is the first of four items the reference asks for.
2. **Attach the log files.** Zoom's official retrieval guides give the most up-to-date instructions for collecting them. The Video SDK guide is at https://developers.zoom.us/blog/vsdk-log-retrieval-instructions/, and the Meeting SDK guide is at https://developers.zoom.us/blog/msdk-log-retrieval-instructions/.
3. **Describe the steps to reproduce** the problem.
4. **Include the error codes**, and check any 0 first. The reference's own wording is "check if 0 means success!", and its error code table lists 0 as "Success (NOT error!)" on all platforms.

An LLM or agent working through step 2 may find that a guide URL returns 404 or has moved. In that case the reference directs it to run a web search for "zoom sdk log retrieval instructions" and locate the current documentation that way.

Once the four items are ready, two channels are available. Support tickets are opened through developer support at https://devsupport.zoom.us/, and questions can be posted on the developer forum at https://devforum.zoom.us/.

Web SDK problems call for one more piece of evidence, the Web Tracking ID. It is the value of the `x-zm-trackingid` response header, and it helps Zoom support trace the session. The reference says to include it along with the relevant logs when asking for assistance.